Training models on biological data, building internal data platforms and solutions, and combining proprietary datasets with Open Targets data are tasks for R&D IT teams, machine learning engineers, data engineers and bioinformaticians. For this work, Claude offers an integration that reaches the drug target and disease association data of the Open Targets Platform: the Open Targets connector.